To have Claude follow a specialized workflow, a user can package the instructions for it, and that package teaches Claude the workflow. Document creation is already covered by packages that are built in, while users can write their own for other workflows. Anthropic's name for these instruction packages, both the built-in ones and the custom ones, is Skills.